**When the tunnel client stops during a redeploy, everything in progress dies instantly, right? We run the Claude Enterprise MCP tunnel on one Compose box.**

No. A stopping tunnel client refuses new requests, but calls that are already open get up to 60 seconds to end.

On a single Docker Compose host, the cost falls on new requests. The host accepts none until the open calls have ended and the new tunnel client has connected, which leaves a gap in service.

The no-gap procedure avoids this by starting a second Compose project from the same directory before the first one is stopped. It works only when four conditions all hold, one being that the tunnel is below its tunnel client limit. If any condition fails, deploy the change with the gap.